**Q: I figured I'd need to write up our slide template in detail for Claude Cowork, with fonts, title placement and so on. Is that the right approach?**

There's a shorter route: point Claude Cowork at last quarter's deck and tell it to match that layout. The actual deck then serves as the example, instead of a written description of the template. Put the earlier deck (say, `Q4-board-finance.pptx`) in the working folder with the variance workbook, or let the Google Drive connector pull it from your shared FP&A folder. Then include a line like this in the prompt:

```
Match last quarter's deck layout and write the .pptx to the close folder.
```